**Q: Our Anthropic federation rule has `token_lifetime_seconds: 600`. I read that as "reject Entra tokens that live longer than ten minutes". Will that block our Azure managed identity?**

It won't, because that field doesn't describe the Microsoft Entra token. In a Workload Identity Federation rule for the Claude API, `token_lifetime_seconds` is the lifetime of the Anthropic access token that the exchange returns. With `600`, the access token lasts 600 seconds, and the Anthropic SDK refreshes it for you.

The setting that limits the accepted lifetime of the incoming Entra token is a different one: `max_jwt_lifetime_seconds` on the federation issuer. Managed identity workloads need that issuer value set to `86400`.